A compiler older than 1.94.1 falls below the requirement for Anthropic's Rust library for the Claude API, so the toolchain version is worth checking first. The sample code Anthropic provides assumes the newest stable Rust release. With a suitable toolchain in place, the project needs an async runtime and the client library. The runtime is Tokio, added by `cargo add tokio --features macros,rt-multi-thread`. The client library is the Anthropic Rust SDK, currently in beta, and `cargo add anthropic` brings it in.